**Worked example: computing MAD outlier bounds**

The scverse QC guidelines in the single-cell-rna-qc skill (bio-research plugin, Anthropic's knowledge-work-plugins repository) flag outlier cells in single-cell RNA-seq data with the Median Absolute Deviation, or MAD. They prefer it to a fixed rule such as "remove cells with <500 genes" because protocols, tissues and species all produce different ranges, and a fixed cutoff is arbitrary rather than data-driven. MAD is robust to outliers and adapts to the dataset. The definitions are:

```
MAD = median(|X - median(X)|)
Outlier bounds = median ± n_MADs × MAD
```

Take seven illustrative cells whose mitochondrial percentages (MT%, the share of counts from mitochondrial genes) are 2, 3, 3, 4, 4, 5 and 12.

The median is 4. The absolute deviations from it, sorted, are 0, 0, 1, 1, 1, 2 and 8, so the MAD is 1. For MT% the guidelines recommend 3 MADs on raw percentages, without log transformation, a stricter setting chosen because high MT% strongly indicates dying cells. The upper bound is 4 + 3 × 1 = 7, and the cell at 12% lies beyond it. That cell also exceeds the additional hard threshold of 8%, a conservative cutoff that works across most tissues and should be raised to 10-15% for metabolically active cell types.

Count depth and genes per cell are treated differently. Both are log-transformed first, which handles the typical right skew of counts, and both use 5 MADs. That setting is very permissive: it retains rare populations while catching extreme outliers such as empty droplets and debris. The gene-count filter is most informative when combined with the count filter.